The second `helm upgrade` run is what turns autoscaling back on for self-hosted Claude Managed Agents servers on Kubernetes that were stopped for an upgrade, rollback, or restore. Wait until the servers started by the first run are ready, then repeat the command without `--set server.autoscaling.enabled=false --set server.replicas=2`. The number of servers falls to one for a brief time. If Helm reports a conflict during the process, Anthropic documents a separate fix for `.spec.replicas` conflicts.